Most shoppers get quick answers from a retailer's Claude-powered product chat, but a slow minority of conversations draws the complaints. The team therefore chose a high percentile of latency as its target. In the report from their eval hill-climb, the loop that changes the app and reruns a fixed eval, two configurations look almost identical in the latency column.

That column is a mean, so it doesn't answer the question the team asked. Configurations in a latency hill-climb are compared at the chosen percentile, and that figure has to be computed directly from `results.jsonl`, the per-case results file. The team reads the `latency_s` value from each row, calculates its target percentile for each configuration, and compares those numbers. The report's mean plays no part in picking the winner.